**Pull request number or URL argument for `/ship` and `/steward`**

A pull request number such as `41`, or a pull request's URL, tells Claude Code's `/ship` or `/steward` which pull request to work on. This argument is for GitHub.

```text
/steward 41
```

For a watch, the phase in which Claude keeps checking the pull request and pushes fixes, two conditions apply: the pull request has to be your own, and its branch has to be checked out.